**Q: PHP SDK, Managed Agents. Which method gives me live session events, and how do I consume and clean up after it?**

Use `streamStream()` on `$client->beta->sessions->events`. It opens the session's server-sent events (SSE) stream, taking the session ID as its first argument. The returned object is iterable, so a plain `foreach` yields one event at a time. Call `$stream->close()` once the loop ends.

```php
$stream = $client->beta->sessions->events->streamStream(
    $session->id,
    requestOptions: ['transporter' => new GuzzleHttp\Client(['stream' => true])],
);

// send your user.message event here

foreach ($stream as $event) {
    echo "{$event->type}\n";
    if ($event->type === 'session.status_idle' && $event->stopReason->type !== 'requires_action') {
        break;
    }
    if ($event->type === 'session.status_terminated') {
        break;
    }
}
$stream->close();
```

The streaming Guzzle client is needed because PHP's default buffered client never returns on this open-ended stream. This loop only prints event types; a real one also answers paused tool calls.